Amara leads a data team at a health insurer where some people work in Zsh, some in Bash, and some in PowerShell. She started drafting three sets of instructions for finding out whether their Claude Code install is recent enough for the HIPAA configuration. That is the Claude Enterprise setting for organizations that handle protected health information under a Business Associate Agreement with Anthropic.

One instruction is enough, because the version command is identical in Bash, Zsh, and PowerShell:

```bash
claude --version
```

An installation supported under the HIPAA configuration prints `2.1.285 (Claude Code)` or a higher number. Anyone who sees a lower number needs to update. The command reports the Claude Code version; Claude Desktop has its own minimum, v2.19675.0. Anthropic raises the minimum version over time, so a passing result today isn't permanent.